**Claude Files API, Python: how do I list every file? Do I have to write a pagination loop?**

No pagination code is needed. Loop directly over what `client.files.list()` returns, and the Anthropic Python SDK fetches each further page for you until all files have been seen.

```python
import anthropic

client = anthropic.Anthropic()

for f in client.files.list():
    print(f"{f.id}: {f.filename} ({f.size_bytes} bytes)")
```

Each item exposes `id`, `filename` and `size_bytes`. Listing is free, as are uploading and deleting. The Files API is out of beta, so call `client.files` without a beta header, on SDK 0.124.0 or later. It isn't offered on Amazon Bedrock or Google Vertex AI.